**Where do an agent's credentials live?**

Tomás has taken over an agent project from a colleague who left. In the logs he keeps seeing IDs that begin with `vlt_`, and he needs to know what they point to before he cleans anything up.

An ID such as `vlt_011CZkZDLs7fYzm1hXNPeRjv` identifies a vault. In the Claude API's beta interface, a vault stores credentials for use by agents during sessions. The API represents it as a `BetaManagedAgentsVault` object, and its JSON carries `"type": "vault"`.

This tells Tomás what he is handling: each of those IDs refers to a container of credentials that agents use while their sessions run. When he finds one that should be archived, he can send a POST to `/v1/vaults/{vault_id}/archive`, the beta Archive a Vault endpoint, which returns the `BetaManagedAgentsVault` object.